**Why an automatic retry loop makes things worse**

Marta writes software for a running club, including a training-log MCP App that renders in Claude. Out of habit, she wrapped her request to Claude in a loop that resends after any failure, and she grays out the button once it has been clicked. Runners now see refusals and have no way to try again.

She should reverse both choices. An MCP App shouldn't retry `app.sendMessage` in code. Claude can refuse messages that are sent quickly one after another, and after the user declines a message, Claude can refuse later messages for a short time. The retry belongs to the user: the view (one rendered instance of the app's UI in Claude) should keep the control that sends the message usable. Marta makes one `app.sendMessage` call per click, shows a status, and leaves the button enabled.